The satisfaction ask in Anthropic's `k12-lesson-plan-creation` skill is the second element of the message that closes each output turn. Claude is told to ask whether the teacher is satisfied with every artifact produced or wants changes. The artifacts are the documents in the package, such as the lesson plan, the student materials and the observation template. The skill's instruction is explicit: "Do not skip the ask."